**A temporary S3 link is rejected**

Ravi, a cloud engineer at an architecture firm, stores skill files for the firm's staff in Amazon S3. He generates a pre-signed link for one file and pastes it into the Enterprise Admin Console, which refuses it.

Skills for Claude for Microsoft 365 are listed under "Skill bundles", and skills are controlled from the Office Agents page. The console rejects a pre-signed Amazon S3 URL because such a URL holds an AWS access key ID. To serve the file from S3, Ravi needs a URL with no key ID in it, such as an Amazon CloudFront URL.

He can list up to 200 skills, and the add-in's own limits on skill downloads apply as well. Long skill URLs and descriptions can also reach the console's 256 KiB limit for the whole configuration before he lists 200.